The dispatch agent for a locksmith network now runs on Claude Opus 5, and its replies have grown longer while its lookups have multiplied. Customers get the same answers as before. Near the top of the prompt sit two lines added to prop up an older model: "verify twice" and "be maximally thorough."

Those lines are the likely cause. A newer Claude model follows such compensating instructions to the letter, producing extra tool rounds and extra writing that are billed and bring no gain in accuracy. Anthropic measured this on a support-desk evaluation: removing "verify twice" cut the cost per ticket on Claude Opus 5, and removing "be maximally thorough" cut it almost as much.

To find such lines, the developer runs `/claude-api prompt-audit` in Claude Code, which reports text written for a different model and proposes edits as a diff.